**Q: MagicSchool flags a student's message. Then what?**

Two things happen on the K-12 AI platform, according to Keanon O'Keefe, MagicSchool's Senior Product Manager for AI Trust, Safety, and Quality. First, the teacher receives an in-app alert, while email notification is controlled by site or district admins. Second, MagicSchool's Claude-powered student AI tools, which are separate from the moderation system, respond directly to the student. That response may include relevant resources or recommendations as appropriate. After those two steps, the process varies by district, because each district is governed by its own policies and protocols.